Blocking an unsafe tool call is a matter of timing: the check has to happen after a turn's message is complete and before its tools are executed. With `@anthropic-ai/sdk` for TypeScript and the Claude beta tool runner in streaming mode (`stream: true`), that window is inside the per-turn outer loop, directly after `const message = await messageStream.finalMessage()`. Exiting from there, by throwing or by breaking, prevents execution.

```typescript
for await (const messageStream of runner) {
  const message = await messageStream.finalMessage();
  const hasToolUse = message.content.some((b) => b.type === "tool_use");
  if (hasToolUse && message.stop_reason === "end_turn") break;
}
```